**`aiplatform.googleapis.com` and the rest of the Google Cloud setup**

`aiplatform.googleapis.com` is the API that a project must have enabled before a self-hosted Claude Managed Agents server calls Claude Models on Google Cloud (Google managed) in it. The Claude models you use must be enabled there too. The caller is the identity from Google Application Default Credentials: either the file that `GOOGLE_APPLICATION_CREDENTIALS` names, or the service account attached by Compute Engine, Cloud Run, or GKE. Give that identity `roles/aiplatform.user` on the project.